Support tickets keep reaching Kwame with the same complaint: a user expected fast mode in his company's coding tool, it is off, and the interface gives no explanation. His team answers each ticket by guessing.

The Claude Agent SDK for TypeScript passes the reason to the host application. Version 0.3.219 added `fast_mode_disabled_reason` to result and init messages so that SDK hosts can explain why fast mode is off.

Kwame can read `fast_mode_disabled_reason` in two places. The init message lets the tool show an explanation beside the fast mode indicator as the session starts, and result messages let it refresh that explanation as work finishes. He can also attach the value to support reports. The tool needs to run on 0.3.219 or later.